"Agent Battle: Mine the most diamonds in 45 minutes" was a session on the program of Code w/ Claude 2026 San Francisco, Anthropic's developer conference. Its session type was workshop. The slot was set for May 7, 2026, in San Francisco, USA, starting at 3:00 PM and ending at 3:45 PM. The listed speaker was Matt Roknich of Anthropic.